The destination of an outgoing agent-to-agent message in a Claude Managed Agents session (beta, Claude API) is recorded on the `agent.thread_message_sent` event. The receiving thread appears by its public ID, prefixed `sthr_`, in the field `to_session_thread_id`. For a message addressed to a callable agent, the event can also state that agent's name, whereas a message addressed to the primary agent leaves the name out. The optional field that holds this name is `to_agent_name`.